The Schedule of Activities in the clinical-trial-protocol skill, part of Anthropic's anthropics/healthcare repository, uses three marking conventions. `X` means a procedure is performed at that visit. `X---X` means it is continuous, and the skill applies it to concomitant medications and to adverse event (AE) assessment. Footnotes are written `^a^`, `^b^` and `^c^`.